**Old connections that still take up room**

Over several months, consultant Farah attached many outside services to Claude Code for one-off jobs. She left them in place on the assumption that a tool she never calls costs nothing.

An idle connection does have a cost. These services are MCP (Model Context Protocol) servers, and each connected server takes some space in Claude's context window. The reason is that its tool names and server instructions load into every session. Removing servers that are no longer used keeps that space free.

Farah can review what is configured and then remove what she has finished with, such as the documentation server she once added as `claude-code-docs`:

```bash
claude mcp list
claude mcp remove claude-code-docs
```

She repeats the second command with the name of each server she no longer needs, and Claude Code confirms every removal.